Last month Greg, a freelance copywriter, arranged for Claude to remind him that Saturday mornings belong to his running club. The club has since moved to Sundays, and he cannot remember where he made the setting. He was using quiet hours, which add light friction during reserved windows. They live on the same page as break reminders, the nudges that follow a set amount of daily time with Claude. That page is Settings > Wellbeing. If Greg has the older Settings layout, the same controls sit under Settings > Time and focus. He uses this one location, in Claude on the web or Claude Desktop, to create, edit, or remove either control. Both features are in beta on Free, Pro, Max, and Ultra plans.